**Is scanning `attachment` blocks enough to catch document content?**

*Our Inference hooks policy reads only attachments, since that's where files go. A teammate thinks we're missing some documents. Are we?*

Your teammate is right that you can miss them. In an Inference hooks transcript (a Claude Enterprise feature), a document's text may reach your AI security server in an `attachment`, a `text`, or a `tool_result` block. Check all three. In Python, for one parsed `block`:

```python
if block["type"] in ("attachment", "text"):
    doc_text = block.get("text") or ""
elif block["type"] == "tool_result":
    doc_text = block["content"]
else:
    doc_text = ""
```

One case limits what you see. If Claude receives only an attachment's file path, the transcript contains just the text that tools return from that file.